Darnell, a data engineer at a retailer, is about to follow a guide for setting up Claude on Google Cloud when he notices that his team's existing requests go to `aiplatform.googleapis.com`. The guide's commands never mention that address.

That host is an Agent Platform host, and it means his team has the Google managed service, where Google operates Claude models as part of Google Cloud's Agent Platform. Two other signs point the same way: the Python SDK client `AnthropicVertex` in the code, and Claude models on the Model Garden page of the Google Cloud console.

The guide he opened covers the other service, Claude Models on Google Cloud (Anthropic managed), which uses `AnthropicGoogleCloud` and `claude.googleapis.com`. Those steps don't apply to his service. Darnell should follow Set up Claude on Google Cloud (Google managed) instead.